**Can I drop "Deliberate?" from the table of causes?** *An edit breaks thinking on Claude Sonnet 5.5 whether we meant it or not, so the column looks redundant.*

Keep it. In a preserved-thinking migration report, which documents the history edits that invalidate earlier `thinking` blocks on the Claude API, the "Causes found" table has seven required columns:

```
Pattern | Site (file:line) | Traffic class | Deliberate? | Conversations affected | First-break turn | Reasoning lost (turns)
```

You're correct that the check treats both kinds of edit alike. The column still tells readers whether a row is intended behavior, such as a per-turn reminder injected and later stripped, or an accident, such as a lossy round trip through your own message types. Caption the table "ranked by reasoning lost" and order the rows that way.